Not every alert is correct. A sports club's administrator reads the entire conversation behind a warning about the club's membership-renewal agent and concludes that the agent did exactly what the staff intended. He wants to mark the flag as mistaken without changing the agent.

Risk detection in Claude Managed Agents lets an administrator dismiss a flag that is a mistake. Findings are grouped by session, so he finds the session's row, opens the menu (⋯) on it, and clicks **Dismiss session**.

A dismissal can't be undone. To be sure first, he can read the evidence under **From the transcript**, open an excerpt, and click **Open session** to see the whole session.